**Q: My parser crashed because a Bedrock session response had no `budget` key at all. I expected null. Is that a bug?**

It is expected behavior. In Claude Managed Agents on Amazon Bedrock (beta), the `budget` field of a session object is the session's enforced spend ceiling, returned as a `BetaManagedAgentsBudgetLimit`. When no budget is set, the field is null. The field can also be absent from the response, and clients should read that as no budget too.

Your code therefore has three cases to handle for the object returned by `POST /anthropic/v1/sessions`: a budget object, an explicit null, and a missing key. Treat the last two identically, and mark the field as both optional and nullable in your own types.